**Q: Model outputs in my Claude eval include both HTML snippets and SVG icons. One rendering approach for both?**

They take different elements. On a custom eval or hillclimb page, model-written SVG is displayed only through an `<img>`. The page's Content-Security-Policy allows only `data:` images, so inline it as a `data:` URI.

Model-written HTML is displayed only inside an `<iframe>`. The markup goes in the `srcdoc` attribute, escaped like any other attribute value, and the `sandbox` attribute has no `allow-` flags at all:

```html
<iframe sandbox srcdoc="&lt;h1 class=&quot;title&quot;&gt;Hello&lt;/h1&gt;"></iframe>
```

Neither kind of output is pasted into the page's own markup, because anything the model wrote counts as data.